A marketing lead wants a dashboard she can click through, fed by her real accounts, and she doesn't want to wait for a developer. Tasklet's Instant Apps feature, described as recently launched in Anthropic's case study, lets agents generate live, interactive web applications on the fly, connected to the user's real data. A user can ask for a marketing dashboard and have one built in minutes, wired directly to their accounts. The feature relies on Claude's code generation to produce functional UI rather than static output, which CEO Andrew Lee says wasn't possible with earlier models. Lee saw Instant Apps and computer use, where Claude operates a browser, as the areas in which Claude's latest models pulled furthest ahead. Tasklet's product was running on Claude Sonnet 4.6 and Claude Opus 4.6 at that time.